**Forum thread: "Porting my request settings to Swift, three have no home"**

> My server prototype calls the Messages API with a stop sequence, a beta header and hand-placed cache breakpoints. I'm now on iOS 27 with Claude for Foundation Models. Where do these go?
>
> ```swift
> let model = ClaudeLanguageModel(name: .sonnet5, auth: .apiKey("YOUR_API_KEY"))
> let session = LanguageModelSession(model: model, tools: [FindRestaurantsTool()])
> ```

**Accepted answer**

None of the three has a place in that code, and one reason covers all of them. Claude for Foundation Models (a beta Swift package) exposes Claude through Apple's Foundation Models provider protocol. Whatever that protocol can express is surfaced, and whatever it has no representation for is unavailable.

- **Stop sequence.** Your `LanguageModelSession` cannot be given one, because the protocol has no such concept. If you wanted the stop sequence to keep output in a fixed shape, look at structured output, which the package does support:

```swift
@Generable
struct Trip {
  @Guide(description: "Destination city") var destination: String
  @Guide(description: "Length in days") var days: Int
}

let response = try await session.respond(to: "Plan a trip to Tokyo.", generating: Trip.self)
```

- **Beta header.** Beta headers are not available through the package, again because Apple's protocol cannot represent them.
- **Cache breakpoints.** Delete this part of the port. Prompt caching still happens, since the package applies it automatically, but you choose neither where breakpoints go nor the cache TTL.

The package is not a general-purpose Messages API client. For direct access from another language, use the Client SDKs.

One warning about your snippet: `.apiKey` is for development only, since anyone can extract the key from a shipped app. Move to App Attest or a proxy before release.